**How to run two outcomes back to back in one Managed Agents session (Python)**

Claude Managed Agents (beta) lets a session pursue an outcome, a described end result that a grader scores against a rubric. A session holds just one outcome at a time, so two goals have to be chained in sequence.

**Step 1. Start the first outcome.** Send a `user.define_outcome` event to an existing session with the Python SDK. Here `session` is that session and `rubric` is a markdown rubric uploaded through the Files API.

```python
client.beta.sessions.events.send(
    session_id=session.id,
    events=[
        {
            "type": "user.define_outcome",
            "description": "Build a DCF model for Costco in .xlsx",
            "rubric": {"type": "file", "file_id": rubric.id},
            "max_iterations": 5,
        }
    ],
)
```

**Step 2. Keep the identifier.** On receipt, the event is echoed back with a `processed_at` timestamp and an `outcome_id`. The evaluation events carry the same `outcome_id` field, which lets you tell the first outcome from the second.

**Step 3. Let it run.** No prompting is needed. The agent iterates by itself until it succeeds or uses up its iterations. A `user.message` event can direct the work along the way, but sending one is your choice.

**Step 4. Wait for the terminal `span.outcome_evaluation_end` event.** An end event whose `result` is `needs_revision` is not the last one, since the agent then begins another iteration cycle.

**Step 5. Send the next `user.define_outcome`.** Use the same call with a new description and rubric. The session keeps the history of the earlier outcome. If the remaining work is a discussion and not a graded deliverable, skip the second outcome and continue the session as an ordinary conversational one.